**The certificate check failed once, and now a cluster has an extra Secret**

Suppose that, while swapping the certificate authority (CA) and key you supplied to a Claude Enterprise MCP tunnel on Helm, the certificate check didn't print `OK`, so you repeated the step that issues a server certificate. If the retry left behind a new Secret that nothing uses, it needs deleting. Compare names first: whatever `certificates.caSecret` holds stays, and so does `mcp-tunnel`. The spare one goes, in every cluster, during the last step, "Delete the old CA's Secret on Helm".